**URL policy scope in the browser SDK toolset**

The URL policy, passed as `url_policy` (Python) or `urlPolicy` (TypeScript) to Claude's beta browser toolset class, sees `navigate` calls and nothing else. Requests that a page makes never reach it. Neither do pages that open some other way, for example through a link Claude clicks or through a redirect. To cover those cases, intercept requests in the driver, the code you supply to operate the browser.